**Docker in Claude Code cloud sessions**

Docker is available in Claude Code cloud sessions for running containerized services. To start a project's services, ask Claude to run:

```bash
docker compose up
```

Whether the session can pull an image depends on the network access level of its cloud environment, which is the configuration that the session runs in. The default allowlist of domains includes Docker Hub and other common registries.